**How to read a Claude Managed Agents conversation from OpenTelemetry spans**

These steps assume Full content mode (`content` in the Anthropic SDK), in which spans include model prompts and responses. The default mode, Metadata only, leaves those out.

**1. Choose the scope.** A session can have several threads when multiagent orchestration is on, and its spans can land in more than one trace, for example when a later request starts from a new root trace. For everything, group by `anthropic.session.id` across traces. For a single thread, group by `gen_ai.conversation.id`, which carries the session thread ID.

**2. Put the thread in order.** Sorting one thread's spans by start time turns them into a transcript.

**3. Read each turn.** The `anthropic.session.turn` span, one per agent turn, carries these attributes:

| Attribute | Holds |
| --- | --- |
| `gen_ai.system_instructions` | The system prompt, on a thread's first turn span |
| `gen_ai.input.messages` | Your messages and tool results, `system.message` events, and messages from other threads |
| `gen_ai.output.messages` | The agent's messages, tool uses, and tool results |

**4. Open the steps inside the turn.** Its children include an `anthropic.model_request` span per model request, a span per outcome evaluation, and a tool span per tool that the Claude API runs (the tool span reference lists exceptions). An example is `anthropic.tool_use bash`, where `gen_ai.tool.name` is bash. A nested turn span marks a turn on another thread.

**5. Inspect a tool use.** On the tool span, `gen_ai.tool.call.arguments` shows what the tool was called with, and `anthropic.tool_result.content` shows what it returned.